**I've paged through plenty of REST APIs using page numbers. For Workspace members in the Claude API, do I just send `page=2` to get the next batch?**

List Workspace Members uses cursors rather than page numbers. Each response from `GET /v1/organizations/workspaces/{workspace_id}/members`, one of the Claude API's beta organization endpoints, includes `last_id`, the last ID in that response's `data` array of members. Pass that value as the `after_id` query parameter and you receive the next page:

```bash
curl "https://api.anthropic.com/v1/organizations/workspaces/$WORKSPACE_ID/members?after_id=$LAST_ID" \
    -H 'anthropic-version: 2026-10-21' \
    -H "Authorization: Bearer $ANTHROPIC_API_KEY"
```

Here `$LAST_ID` is the `last_id` from the previous response. The field can be a string or null, so handle the null case before sending it.